**Preventing users from turning off filesystem isolation in Claude Code**

An organization can keep the Claude Code sandbox's filesystem isolation on through managed settings, the settings it deploys. Any one of four choices there is enough: `sandbox.credentials.preset` set to `"standard"`, a `sandbox.credentials.files` entry with `"mode": "deny"`, any other `sandbox.filesystem` key, or an explicit `false` for the opt-out key. Deploying only `Read` or `Edit` deny rules, `envVars` entries, or valid `mask` entries has no locking effect. Once locked, a `true` in user settings or `--settings` is ignored. The opt-out key, with user or managed scope, is `sandbox.filesystem.disabled`.